**Ask an architect: our Claude assistant sticks to legal research**

*Dear architect,*

We built a research tool for lawyers on Claude and plan to offer it with Enterprise Frontier Safeguards (EFS). The system prompt tells Claude to discuss law and nothing else. Users type questions and read Claude's replies unchanged. I say the tool is non-promptable. My cofounder disagrees. Who is right?

*— Narrow by design*

Dear Narrow,

Your cofounder is. A promptable offering lets end customers, meaning your own customers, give Claude open-ended instructions and get open-ended output. A non-promptable offering reliably limits at least one of those.

Look at the instructions first. Your users type their own requests, which makes the instructions open-ended. Adding a system prompt doesn't alter that.

Then look at the output. It counts as open-ended when users can get Claude to produce almost anything: code, essays, a video of any scene. A coding assistant that takes any request and hands back Claude's code is the plain promptable case. A subject restriction doesn't move your tool out of that category. An assistant that covers a single field, legal research included, remains promptable when end customers ask in their own words and get Claude's answers as written.

The weak point in your argument is enforcement. A system prompt by itself can't make an offering non-promptable. The product needs guardrails.

Should you add guardrails and remain unsure where the tool lands, contact your Anthropic account team before you go live. Explain what users can enter, what appears on their screen, and how the limit is enforced. Treat the tool as promptable until they reply.